**Q: My C# strings arrive in the C++/CLI wrapper as `String^`, but the native library wants wide characters. How do I convert in each direction?**

The basic wrapper pattern in the Zoom plugin's UI Integration Guide for Zoom Video SDK Windows shows both conversions. Include `<msclr\marshal_cppstd.h>` for string conversion, then turn the managed `String^` into a native `std::wstring` with `marshal_as`. Coming back, build a managed string from a `const wchar_t*` with `gcnew String(result)`, and return `nullptr` when the result is null. Below, `m_pNative` is the wrapper's pointer to the native object.

```cpp
// Managed to native
std::wstring nativeParam = msclr::interop::marshal_as<std::wstring>(param);
m_pNative->doSomething(nativeParam.c_str());

// Native to managed
const wchar_t* result = m_pNative->getResult();
return result ? gcnew String(result) : nullptr;
```